There is no model to choose when you set up the test agent for a local MCP tunnel in the Claude Platform quickstart; the instruction is to keep whichever model comes prefilled. A name for the agent does have to be supplied. Both happen inside the **Create session** flow on the Claude Console's Sessions page, once you open the **Agent** dropdown and pick **Create new agent**. MCP tunnels, which connect Claude to private MCP servers, are in research preview on Claude Platform.